Step 12 of the Claude for Manufacturing supplier-quote-request skill is "Compare, in code". It requires every figure in the bid comparison to be computed by code over the supplier bid records and printed from the result, with a figures block as described in `shared/computed-figures.md`. No price is retyped from a PDF into the table. The comparison is internal, so it never goes inside a SENDABLE block, the marked-off text drafted for the buyer to send to a supplier.